When an end customer's company takes a new name, or you suspend their account, their Claude Platform user profile can be changed without resending everything, since fields you omit are left alone. A new `name` or `access_type` overwrites the old one. Within `external_user_details`, overwriting happens field by field, and an attempt to erase a value by sending `null` fails with a `400`. The endpoint for these partial updates is:

```
POST /v1/user_profiles/{id}
```